When several conversations with Claude concern the same course or research topic, it helps to group them and let them share one knowledge base. The feature that creates and organizes related conversations around shared knowledge is called Projects. It is part of a university-sponsored Claude for Education account. Since an institution may have customized certain features or set its own policies, a student with questions about local setup should ask the university's IT department.